**Rolling keep-last-N compaction**

Rolling keep-last-N is a client-side scheme that repeatedly compacts a conversation while retaining its most recent N turns verbatim. On Claude API models with preserved thinking, such as Claude Mythos 5.1, retained turns must have their thinking stripped, and a rolling scheme pays that cost at every compaction. The strip can be compared with `drop_block`, the setting under which the request continues and reasoning after the edit point is lost, as opposed to `error`, which fails the request.